"I fixed the error and cleaned up, yet I get the same message again," a platform engineer at a podcast hosting service writes to his team. He is connecting Claude to the episode database, and his second Argo CD sync failed the moment he started it.

Recovery from a failed setup sync of a Claude Enterprise MCP tunnel allows for this case. Once the setup error is corrected and the leftovers are deleted, the next step is a new sync. The leftovers are the `mcp-tunnel-setup` Job and the other objects that the failed sync left behind. If the new sync fails immediately with the first sync's message, he syncs once more.

Both conditions describe his case: the failure came immediately, and its message matches the first one. On a research preview tunnel, this procedure applies only on release 3.0.0 or later.